**Q: My chat app asked Claude "What's the weather in San Francisco, California?" and it just apologized. Did I break something, and how do I get a real answer?**

Nothing is broken. When no tools are provided, Claude typically responds to that question with something like "I'm sorry, but I don't have access to up-to-date weather information." Claude has only its training data by default, and today's weather isn't part of it. The feature that fixes this is tool use, which bridges Claude and external data sources. In an app built on Claude with Amazon Bedrock, you describe how to get current weather data, Claude asks your server for it, and your server calls a weather API and sends the result back for Claude to use.